SOC 2 Type II and three ISO standards, numbered 27001, 27701 and 42001, are the independent audits claimed for Lusha, the business contacts database and sales intelligence platform. On privacy regulation, the wording used is "GDPR certified, CCPA validated." Lusha makes these claims on the page for its plugin in the Claude marketplace.